**A quick check that subagent tracking works in the Claude Agent SDK**

Asking the agent to hand a minor job to a subagent, for example a listing of the current directory's files, is enough to verify subagent tracking in a Claude Agent SDK application in Python or TypeScript. The tracking callback must be registered before you send that request. Watch for its output at the point where the subagent completes: a callback that logs `agent_id` and `agent_transcript_path` prints the ID and the transcript path then. Seeing that output confirms that the `SubagentStop` hook fires.